An aquarium's water-quality tools run on a machine whose DNS name is managed by an outside contractor. The developer wants an agent to read tank measurements but has no say over where that name points.

Self-hosted Claude Managed Agents handles this by IP address. That route applies when you don't control the DNS records of a Model Context Protocol (MCP) server, the service supplying the agent's tools, or when its private address falls outside `10.0.0.0/8`, `172.16.0.0/12`, and `192.168.0.0/16`.

The developer adds the address to `mcp.allowed_hostnames` in the settings file, applies the change, and uses the address rather than the name in the agent's MCP server URL. The MCP server's certificate must include that address.

One check comes first: other allowed MCP servers can redirect requests to a listed address. The aquarium should list it only if it trusts every other MCP server on its allowlist.